**`app_privilege_token`, `onBehalfToken` and `userZAK`**

`app_privilege_token`, `onBehalfToken` and `userZAK` are join parameter fields for tokens in the Zoom Meeting SDK for Linux. The Zoom plugin's Meeting SDK Linux guide says to check whether each one exists in the SDK version being used. `app_privilege_token` takes an OBF token in v5.15+, `onBehalfToken` takes an OBF token in some versions, and `userZAK` takes a ZAK token as an alternative. Here `params` refers to `join_param.param.withoutloginuserJoin`.

```cpp
// Version-flexible: Check if these fields exist in your SDK version
// params.app_privilege_token = obf_token;  // v5.15+
// params.onBehalfToken = obf_token;        // Some versions
// params.userZAK = zak_token;              // Alternative
```